**Q: I'm a new PM and my lead just asked me to get a feature onto the roadmap. If I use the roadmap-update skill, what should I have ready before I start?**

Have seven details on hand. For adding a new feature, initiative or work item, the roadmap-update skill in Anthropic's Product Management plugin tells Claude to gather the item's name, description, priority, estimated effort, target timeframe, owner and dependencies. The skill also instructs Claude to suggest where the item fits, based on the roadmap's current priorities and capacity. You therefore supply the facts about the feature, and Claude is directed to propose a placement that takes account of what the team already has planned.